Priya maintains a reading-list app and has inherited three services that each let Claude open web pages. All three tool definitions say `"name": "web_fetch"`, yet they list different settings, and she wonders whether they describe the same tool.

They describe versions of one tool. In the beta Messages API (POST `/v1/messages`), the web fetch tool keeps the name `web_fetch` in every version, and the `type` field selects the version. There are four types: `web_fetch_20250910`, `web_fetch_20260209`, `web_fetch_20260309` and `web_fetch_20260318`. The name is how the model calls the tool, so it tells Priya nothing about the version.

She should compare the `type` values. If a service needs `use_cache`, it must use `web_fetch_20260309` or `web_fetch_20260318`. Only `web_fetch_20260318` accepts `response_inclusion`.

```json
{"type": "web_fetch_20260318", "name": "web_fetch"}
```